**Baseline RAG scores in the Claude Cookbook contextual retrieval guide**

Baseline RAG is the plain retrieval pipeline that Anthropic's Claude Cookbook guide "Enhancing RAG with contextual retrieval" (published September 13, 2024) evaluated first. RAG stands for Retrieval Augmented Generation. The baseline embedded code chunks with Voyage AI's `voyage-2` model and ranked them by cosine similarity. Over 248 queries on a dataset of 9 codebases, it scored Pass@5 80.92%, Pass@10 87.15% and Pass@20 90.06%. Pass@k checks whether the correct "golden" chunk appears among the first k results. These three numbers served as the benchmark for later contextual retrieval improvements.